Kwame, a solo practitioner, runs a community skill he installed long ago, and a warning appears before anything executes. The skill's files have not changed, so he wants to know what set it off.

The cause is a date check in the legal-builder-hub plugin from Anthropic's claude-for-legal repository. Authors record in `SKILL.md` frontmatter when they last confirmed their bundled references (`last_verified`) and how long that confirmation holds (`freshness_window`):

```yaml
last_verified: 2026-04-15
freshness_window: 6 months
```

Before executing, the hub's skill-installer checks the date against the window. When the skill is past its window, the installer surfaces a warning before running.

Unchanged files do not prevent this. The hub's auto-updater also treats a stale `last_verified` as a trigger for re-verification, even when the git SHA is the same as before.